`programs.efs.status` is where a platform reads the status of an end customer who gets zero data retention (ZDR), even though the name refers to Enterprise Frontier Safeguards (EFS). The reason is that ZDR and EFS use one shared eligibility mark. ZDR still has its own terms and its own workspace. In the C# and Go SDKs the field is capitalized:

```
programs.efs.status
Programs.Efs.Status   (C#, Go)
```